# Handover memo: thinking settings on our Claude Sonnet 4.6 service

You are inheriting a service whose Claude API requests set `thinking.type` to `"enabled"` with a `budget_tokens` value. That mode is extended thinking, and replacing it with adaptive thinking is the first job on your list.

**Why it matters although nothing is failing.** Claude Sonnet 4.6 and Claude Opus 4.6 still accept `"enabled"`, but extended thinking is deprecated on both. Claude 4.7 and later models, Claude Opus 5.6 for example, answer the same setting with a 400 error. The requests need migrating whether we stay on Claude Sonnet 4.6 or upgrade.

**What the work involves.** There are six items:

1. Remove `budget_tokens` and change `thinking.type` to `"adaptive"`.
2. Pick `output_config.effort`, the new depth control, from our own evaluations.
3. Take the `interleaved-thinking-2025-05-14` beta out of the requests.
4. Make the response code read by block type, so that it copes with or without thinking.
5. Set `display` wherever we show thinking text.
6. Confirm that `max_tokens` has room for both the thinking and the answer.

**How to know it is ready.** Leave traffic where it is until you have run a sample of real requests through the new settings. Compare answer quality, latency and `usage.output_tokens_details.thinking_tokens` with our earlier results. If sample responses finish with a `stop_reason` of `max_tokens`, you have two fixes: raise `max_tokens` or lower the effort level.